**Code review: checking downloaded text against project document metadata**

A Python helper under review compares a project document's text with the metadata from the Claude API compliance endpoint `GET /v1/compliance/apps/projects/documents/{document_id}/metadata`. The `meta` argument is that endpoint's parsed JSON response. The `content` argument is the `content` field from the sibling endpoint `GET /v1/compliance/apps/projects/documents/{document_id}`.

```python
def check(meta, content):
    digest = hashlib.md5(content.encode("utf-16")).hexdigest().upper()
    ok = digest == meta["md5"] and len(content) == meta["size_bytes"]
    return ok, meta["user"]["email_address"]
```

**Hash.** The `md5` field is the lowercase hex MD5 of the content encoded as UTF-8, and it matches the sibling endpoint's `content` field. Encoding as UTF-16 and uppercasing the digest both break the comparison.

**Size.** On a Python string, `len` counts characters, while `size_bytes` counts the bytes of the UTF-8 encoded content. The two differ as soon as the text contains a multi-byte character.

**Creator.** Indexing into `meta["user"]` fails when `user` is null, which happens if the creator's account was deleted or the creator is no longer a member of an organization the key may read.

```python
import hashlib

def check(meta, content):
    data = content.encode("utf-8")
    ok = (hashlib.md5(data).hexdigest() == meta["md5"]
          and len(data) == meta["size_bytes"])
    user = meta["user"]
    return ok, (user["email_address"] if user else None)
```

**Design question.** If the caller only wants to deduplicate documents or match hashes, as a data loss prevention (DLP) consumer might, it can compare the `md5` and `size_bytes` values from the metadata response and avoid downloading every document.